# Case Analysis: Small Teams and Multiple Services at Classmethod

**The constraint.** Classmethod, a Japanese cloud integrator, faced chronic engineering labor shortages. Its response was AI-driven development with Claude Code, and Anthropic's customer story reports productivity gains of up to 10x from that approach.

**The change in structure.** Anthropic's account holds that the effect went beyond raw productivity metrics. "Parallelization of thinking enables simultaneous progress on multiple projects," Classmethod said. Its engineers took on multiple services concurrently, and the company reached development structures that its team size had previously made impossible.

**One project as evidence.** The open-source project "rulesync," which Classmethod developed for its development workflows, indicates how much implementation the tool could carry. According to Anthropic, 99% of the rulesync codebase was implemented using Claude Code. That share describes rulesync specifically.

**The wider aim.** At the time of the story, Classmethod was working to take these capabilities beyond its own engineering team by giving its clients access to AI-powered development tools. It was also positioning itself to help other Japanese companies through the transition to AI-augmented engineering by sharing AI-driven development know-how and deployment strategies. The company's vision, as Anthropic describes it, was to transform how software gets built in Japan by enabling small teams to match the productivity of much larger organizations with Claude Code.